**If I turn on `eager_input_streaming`, do I have to rewrite the code that collects streamed tool arguments?**

No. Fine-grained tool streaming, which you enable by setting `eager_input_streaming` to `true` on a user-defined tool in the Claude Messages API, follows the same accumulation contract as standard tool-use streaming. You still start an empty string when the `tool_use` block opens, append each `partial_json` fragment, and parse when the block closes. The difference is what you can assume afterward. With the field on, the server forwards fragments without validating them, so the string you built might not be valid JSON. Keep your collection loop as it is and make sure the parse step can survive a failure.